**Q: I'm an Owner on our Enterprise plan. I turned off Claude Science completely, yet members say they can still use the bioRxiv and ChEMBL connectors. Shouldn't switching it off have removed those?**

Switching it off doesn't remove them. On Team and Enterprise plans, connectors added with **Claude Science: Life sciences** stay available to members after an Owner turns off **Life sciences**, and also after an Owner turns off all of Claude Science. A connector lets Claude use an outside service, and the ones the plugins list are PubMed, bioRxiv, Clinical Trials (for ClinicalTrials.gov), and ChEMBL.

Taking them away is a separate action. As an Owner, go to **Organization settings > Connectors** and remove the connectors there.